**Claude reasoned, called a tool, got a result, then replied. How many entries is that in a `/claude-api build-eval` trace, and where does the reasoning sit?**

Three entries follow the user's turn in `traces/<id>_rep<k>.json`. The tool call is its own `{role: "tool_call", name, content}` entry, with the pretty-printed arguments as `content`. The result is a separate `{role: "tool_result", content}` entry. Extended thinking gets no entry of its own; it goes in the optional `thinking` field of the assistant or tool_call turn that it preceded.

```json
[
  {"role": "user", "content": "Where is order 1042?"},
  {"role": "tool_call", "name": "get_order",
   "content": "{\n  \"order_id\": \"1042\"\n}",
   "thinking": "Look up the order first."},
  {"role": "tool_result", "content": "{\"state\": \"shipped\"}"},
  {"role": "assistant", "content": "Order 1042 has shipped."}
]
```

Additional calls each add another call entry and result entry.